**Choosing a value without the terminal picker in a Claude Code cloud session**

To switch models in a Claude Code cloud session, type the choice directly after the command, as in `/model sonnet`. The picker or slider that the terminal would show does not open in a session running on cloud infrastructure, so the value is passed as an argument instead. Four commands work this way: `/model`, `/effort`, `/color`, and `/rename`. Each command has availability notes, and its argument form is subject to them.